**Claude Tag Skills view: use next to spend**

The Skills view in Claude Tag analytics, a beta announced on October 26, 2026, puts skill use and spend side by side. Anthropic presents it as a way for an organization to see which skills attached in its Slack channels "are earning their place in your spend" and to take off the ones that aren't. The use figures are how often Claude runs each attached skill.